When a team on Claude Platform needs its traffic encrypted under another key, the existing workspace can't be switched to that key. The route is a second workspace: set it up with the new key, then shift requests over from the old workspace. This is necessary because attaching a customer-managed key (CMEK), the key an organization keeps in its own key management service, is permanent. Organizations get CMEK through the beta Enterprise Frontier Safeguards or through Enterprise Data Controls.